The GitHub authentication step is the last part of setting up Claude Code contribution metrics, a public beta on Claude for Teams and Claude for Enterprise plans. In it, an Owner of the Claude organization selects which GitHub organizations to include in the analysis. If the wanted GitHub organization isn't listed, one of that GitHub organization's owners needs to link it to the Claude organization.